One result per recommended security control, and no edits to any setting: that is what an organization gets when claude.ai compares its Claude configuration with Anthropic's recommendations. A control here means a single recommended setting or practice. Because the comparison only reports, a setting that falls short of the recommendation is not corrected by it. The feature doing this work is Security posture, which sits in claude.ai Organization settings.